Discernment is the name that the AI Fluency for nonprofits course gives to the skill of checking AI output well. Claude Academy's nonprofit tutorial suggests pointing staff to the course, because its policy approach has a person review what Claude produces and treats good checking as a skill. The tutorial's example AI use policy sets a deadline too: staff who use AI complete the AI Fluency for nonprofits course in their first 30 days.